Who executes a tool decides how much handling code a Claude API integration needs. If your program must run the tool and return a `tool_result` block for each `tool_use` block, you are dealing with a client tool. If the results end up incorporated in Claude's answer after Claude has run the tool internally, without further interaction from the user, the tool is a server tool.